Why did the agent stop? In Claude Managed Agents (beta), the `stop_reason` on `session.status_idle` answers that once the agent has finished its current task and awaits input. While it is still processing, the status event is `session.status_running`. An automatic retry after a transient error shows up as `session.status_rescheduled`. Archiving or an unrecoverable error ends the session with `session.status_terminated`. For a typed `error` object with its `retry_status`, look to `session.error`.